A Claude Cowork project can be created from an account's working folder, the folder on your machine that holds files like the usage export, success plan and NPS responses. For account tracking, the project keeps your health criteria, instructions and memory attached. It is the recommended step when you track the account on an ongoing basis.